Mechanics at a bicycle repair chain use a diagnostic assistant that should write Claude's working-out to the workshop log and print only the final advice on the customer slip. The C# developer wants one loop that sends each piece to the right place.

Response content in the Anthropic C# SDK is a list of `ContentBlock` unions, each wrapping one kind of block. The `TryPick*` methods test for a kind and hand back the typed object:

```csharp
foreach (var block in response.Content)
{
    if (block.TryPickThinking(out ThinkingBlock? t))
    {
        Console.WriteLine($"[log] {t.Thinking}");
    }
    else if (block.TryPickText(out TextBlock? text))
    {
        Console.WriteLine(text.Text);
    }
}
```

`TryPickThinking` exposes the reasoning as `t.Thinking`, and `TryPickText` exposes the answer as `text.Text`. Thinking blocks come before the `TextBlock` in `Content`, so the log lines are written ahead of the advice.